Two entries for one product can appear in Cowork: an owner with Trello attached may find an authorized `Trello` and an unauthorized `small-business:trello`, both pointing to the same server. Collapsing them into one is beyond what Anthropic's small-business plugin can do, because the duplication is a platform behaviour. It arises because Cowork registers each declared server under the plugin's name and does not always merge it with the owner's account connection. The declarations come from the manifest, `.mcp.json`, which includes every router-map connector so the plugin page can list them.